# Release checklist: opening Linked billing to real customers

Use this list before customers outside your team connect. Linked billing (beta, Claude Platform OAuth) lets a customer approve your OAuth app once so that your back end can bill Claude API requests to their Claude organization. As a Beta Service it can change, and it might not be suitable for production use.

**Evidence from the test customer**

- [ ] A second organization of yours has linked, and a request was billed to it.
- [ ] Someone with the Admin or Billing role in that organization opened its Linked platforms page (https://platform.claude.com/keys/linked-platforms) and saw your app's spend this month against the cap. Allow about a minute for this.
- [ ] The same page was revisited later for your app's monthly cost and usage, which update every few hours.

**Text on the screen that starts the link**

- [ ] It states that approval needs a person who holds the Admin or Billing role in the customer's Claude organization.
- [ ] The account in your product that is about to be linked is displayed beside the button.
- [ ] It asks the customer to look at the Claude account shown on the approval page and make sure it's the intended one.

**Text after the code exchange**

- [ ] The confirmation says "linked". It makes no claim that billing is active, because an organization can finish linking before Anthropic is able to bill it, such as one that hasn't set up billing yet.

**Last step**

- [ ] Publish the app once the test works. Until the app is live, only people on its **Test users** list can link it, so publishing is what lets your customers connect.